With setup finished and two IDs stored, one for a persistent agent and one for an environment, opening a Claude Managed Agents (beta) session in Rust takes a single awaited request. The IDs are placed in a `SessionCreateParams`, and the request returns the session, whose `id` can be read straight away. No beta header has to be set by hand. In the Anthropic Rust SDK the call is `client.beta().sessions().create(params)`:

```rust
let params = SessionCreateParams::builder().agent(&agent_id).environment_id(&environment_id).build();
let session = client.beta().sessions().create(params).await?;
println!("{}", session.id);
```

For cloud platform clients, it exists on `platforms::aws` and `platforms::google_cloud` only.